**I wrote a sanitizer that deletes `fallback` blocks and old thinking before each request. Still needed?**

For those two jobs, mostly not. A `fallback` block marks a handover from one model to another, and the Claude SDKs' client-side refusal fallback middleware (beta) takes these blocks out of the history before sending, so responses can be stored unchanged. Thinking blocks in turns that contain no `fallback` block pass through as they are, and the API drops those the fallback model can't read.

Keep some cleanup for turns that do hold a `fallback` block. After a fallback partway through a stream, Python, TypeScript, and Ruby leave the other pre-fallback blocks for you to omit, and PHP removes only unanswered `tool_use` blocks on streaming requests. Also, a client lacking the middleware sends `fallback` blocks untouched and needs a `server-side-fallback` beta.